**Q: Pods are gone and containers are down, so nothing from a compromised MCP tunnel can restart, right? (Claude Enterprise)**

Not quite. Before you delete the stored credentials, handle what can still run:

* **Docker Compose:** Remove the daily renewal unless you reuse the directory.
* **Argo CD:** Delete the Application if you don't reuse it. Automated sync brings the Deployment back.
* **`kubectl apply`:** Delete from the cluster the resources in this install's manifests.

Whether you may reuse files depends on the tunnel. If its banner said "This is a beta tunnel," you don't reuse its Helm values or its Docker Compose directory, so on Docker Compose the daily renewal has to be removed.